**Q: Is there an official way to call Claude from my terminal without writing a whole program first? I just want to poke at the API from a shell.**

Yes. Anthropic's official command-line tool for the Claude Platform is called `ant`. It puts the Claude API in your terminal, so you can send messages, manage agents and sessions, and upload files from a shell prompt. It also lets you script against every API endpoint, which makes it usable in shell scripts as well as for one-off experiments. After installing it and signing in, a first request looks like this:

```sh
ant messages create \
  --max-tokens 1024 \
  --message '{role: user, content: "Hello, Claude"}' \
  --model claude-opus-5-6
```

The full documentation for `ant` is at platform.claude.com/docs/en/api/sdks/cli.